**Q: The chart numbers in the initiating-coverage skill go up to 35, but only 25 are required. Which ones are which?**

Task 4 (Chart Generation) of the initiating-coverage skill in Anthropic's financial-services repository sorts the 25 required charts into six groups. Investment Summary has chart 01. Financial Performance has charts 02, 03, 04, 10, 11, 12 and 14. Company 101 has charts 05 through 09, plus 15 and 16. Competitive/Market has charts 17 and 18, Scenario Analysis has chart 13, and Valuation has charts 28 through 34. The remaining ten numbers, charts 19-27 and chart 35, are optional. They cover subjects such as customer acquisition, unit economics and product roadmap, and adding 1-10 of them raises the total to 26-35.